The `stop_reason` field on a `session.status_idle` event explains two things about a Claude Managed Agents session: why it stopped, and what type of further action the user has to take. The value is an object, not a plain string. Its `type` names the reason, for example `"requires_action"`, and an `event_ids` array can accompany it, as here:

```json
"stop_reason": {
  "event_ids": [
    "sevt_123"
  ],
  "type": "requires_action"
}
```